**Q: I saw `document_text_limit_exceeded` in the Claude Messages API's error list. That only applies to big PDFs, so my requests with cited documents and web search results are unaffected, correct?**

No, they can trigger it too. The Claude Messages API returns HTTP 400 with `error_code: "document_text_limit_exceeded"` under either of two conditions. One is that the request's PDFs hold too much text. The other is that its cited documents and web search results could be split into too many sentences. The remedy in both cases is to send less text. The error's `details` is a `DocumentTextLimitExceededErrorDetails` object, and its only field is the same `error_code`.